An embedded kiosk at a climbing gym explains route grades to beginners, and its firmware talks to the Claude API over raw HTTP. The request template has one slot for a credential, the `x-api-key` header. When the developer switches from an API key to an OAuth bearer token, he drops the token into that same slot, and every call returns 401 `authentication_error`.

The header is the problem. An OAuth bearer token sent through `x-api-key` is one of the causes of a 401 from the Claude API. The token belongs in the `Authorization` header with the `Bearer` prefix.

Rejected with 401:

```http
x-api-key: <token>
```

Correct for an OAuth token:

```http
Authorization: Bearer <token>
```

Since 401 is not a retryable error, resending the old request does not help; the template has to change.